**The Security posture endpoint knows about things my SIEM never received. How are those classified?**

Two rows of the daily Compliance API check's decision table cover this, both with the verdict Look into.

Row 10 applies when `attestation` is present but you have no stored activity for the control, or all of them are older than `attested_at`. Follow the placeholder rules, which govern records that stand in for what one side lacks.

Row 11 applies when `status` is `failed`, `current_value` is `null`, and the newest stored activity is absent or has a value other than `control_failed`. Your store is missing an attestation as Failed. Follow the placeholder rules there too, and act once when `status` leaves `failed`.